**Q: Code review found our Claude in Microsoft Foundry key hardcoded in a script, sent as `x-api-key`. Another script uses `api-key`. Which is the bug?**

The hardcoding is the problem; the headers are both valid. An HTTP request to Claude in Microsoft Foundry can send the API key in either `api-key` or `x-api-key`. The value is the **Key** shown on your deployment's **Details** tab in the Foundry portal.

Keep that key out of the commit. Whoever has access to it can make requests to Claude through your Foundry resource, so it should never go into version control or be shared publicly. If you use the Anthropic SDK's Foundry client, it can read the key from the `ANTHROPIC_FOUNDRY_API_KEY` environment variable.